A senior analyst has a finished projection model and now faces the question his readers care about most: what is the company worth, and what price target does that imply?

In the initiating-coverage skill from Anthropic's anthropics/financial-services repository, a five-task workflow for first-time equity research reports, this is Task 3, Valuation Analysis. It requires the financial model from Task 2, and Claude is told to verify that this input exists before starting. The task covers DCF and comparable companies, and it produces a valuation and a price target.

Delivery comes in two parts: a valuation analysis as a .md file, and Excel tabs added to the Task 2 file. Nothing else is to be created. According to the repository's README, outputs are drafts for review by a qualified professional, so the analyst remains responsible for verifying the result.